# Glossary of Compliance API terms

**Compliance API.** The Anthropic API through which Claude Enterprise and Claude Console customers reach their organization's Activity Feed programmatically. Its users are security, legal, and compliance teams, who audit activity, retrieve or delete content, and forward events to downstream tools.

**Activity Feed.** The endpoint `GET /v1/compliance/activities`. A successful call yields a JSON object whose `data` field is an array of `Activity` records, accompanied by `has_more`, `first_id`, and `last_id`.

**Scope.** A permission carried by a credential. Together with the credential's type, scopes decide what it can reach. Any key with `read:compliance_activities` can read the Activity Feed.

**Compliance Access Key.** The key type required, with the relevant scope, by all Compliance API endpoints apart from three cases: the Activity Feed, the Safety Case endpoints, and reading a flagged message.

**Safety Case endpoints.** Endpoints that accept some Compliance Access Keys and some Console Admin API keys.

**Access token.** The credential used in place of a key when reading a flagged message.

**Parent organization.** The single top-level container of a Claude Enterprise tenant, where identity is centralized.

**claude.ai organization.** One of the two kinds of organization linked to a parent; its users chat and store content there.

**Claude Console organization.** The other linked kind, where users manage their Claude API workloads. One with no parent is called standalone.